**Our admin set the workspace's default inference geo to `"us"`. I figured that only touched plain Messages calls, so my Claude Managed Agents still route globally unless I edit each one. Correct?**

No, the workspace default reaches them too. In Claude Managed Agents, an agent whose model configuration doesn't pin `inference_geo` follows the workspace's default inference geo on each request. With that default at `"us"`, the unpinned agent's model inference runs only on US-based infrastructure.

Inference geo is the setting for where model inference runs, and Managed Agents gives you two more places to state it. You can pin `inference_geo` in the agent's model configuration, which then governs sessions running that agent. You can also override it for one session, and that override is supplied at the moment the session is created.